**Q: What happens to employees' own mods if I turn on `allowManagedModsOnly` for Claude Code's sec-default?**

Set it in managed settings:

```json
{
  "pluginConfigs": {
    "cc-plugin-sec-default@builtin": {
      "options": { "allowManagedModsOnly": true }
    }
  }
}
```

At `plugin.register`, sec-default then keeps out any hooks module in the `user` tier, meaning one a person installed, named with `--plugin-dir`, or keeps in their mods folder. The plugin continues past the user tier with `provides.modules` emptied, unless it is in a dev-mods folder, where it is refused whole. A separate option, `forceHotReloadPrompt`, makes a plugin in a session's dev-mods folder be asked about, with or without a hooks module, unless a person already said yes to that folder there.